**Confirming that an OpenShell policy held**

The NVIDIA OpenShell quickstart for Claude Managed Agents (anthropics/claude-quickstarts) confines each session's sandbox to what `policy.yaml` allows. Its first session tests this by asking the agent to run five commands and report the exact results. Three of them are supposed to fail. Writes to `/workspace` and `/tmp` succeed. A write to `/etc` gives `Permission denied`. Running `curl https://example.com` gives `curl: (7) Failed to connect`, and `curl https://api.anthropic.com/v1/models` returns a 403 body containing `"error":"policy_denied"`, since that host is allowed while that route is not.

The agent's report is stored as `agent.message` events on the session, whose ID is held in `$session`:

```sh
ant beta:sessions:events list \
  --session-id "$session" \
  --type agent.message \
  --transform 'content.#.text' \
  --format yaml
```

That report is the agent's own account. OpenShell keeps a separate record that does not depend on what the agent says, with one `ALLOWED` or `DENIED` line per connection and per request, each giving the program, the destination and the reason. With `$sandbox` holding the sandbox name:

```sh
openshell logs "$sandbox" --source sandbox -n 500 | grep -E 'ALLOWED|DENIED' | grep -v SSH:
openshell rule get "$sandbox" --status pending
```

Two limits apply to the log. Filesystem denials are not logged, so the refused `/etc` write does not appear in it, and the option `--level warn` hides policy events and should be left off.

The second command lists rules that OpenShell drafted from blocked connections, in this test one for `example.com`. A drafted rule has no effect until a person approves it. The `openshell-sandbox` setup skill says to read the list as a summary of what was blocked, to approve nothing for the sake of a passing demo, and to leave the gateway's approval mode on manual.